**Edited my MCP server, closed the Claude Desktop window, still seeing old behavior**

*I changed my Model Context Protocol (MCP) server's code, closed the Claude Desktop window and opened it again. Nothing changed. Closing the window counts as a restart, right?*

It doesn't. After server code changes you need to restart the MCP client, and for Claude Desktop that means fully quitting the app and reopening it. Closing the window is not enough.

Configuration changes, such as edits to `claude_desktop_config.json`, also call for restarting the MCP client before you test them.

If you're making many small edits, use the MCP Inspector during development. It's the interactive testing UI for MCP servers and the tool to use for quick iteration.